Telling which organization-level entry a Claude workspace override relates to is possible from the override entry itself. This excerpt of a sample Rate Limits API workspace entry leaves out its `group` and `limits` fields:

```json
{
  "workspace_id": "wrkspc_01JwQvzr7rXLA5AGx3HKfFUJ",
  "rate_limit_id": "rlt_01NwFawrTvAijwqn8AjKVBPS",
  "type": "workspace_rate_limit",
  "models": ["claude-opus-5-5", "claude-opus-5-6"]
}
```

In the sample response from `/v1/organizations/rate_limits`, the entry covering the same two models has `"id": "rlt_01NwFawrTvAijwqn8AjKVBPS"`. In these examples, then, the workspace entry carries the organization entry's `id` in `rate_limit_id`.